`client.organization.users` is the Anthropic Python SDK resource for an organization's users. `retrieve(user_id)` sends GET /v1/organizations/users/{user_id}, and `update(user_id, **params)` sends POST to that same path; both return an `OrganizationUser`. `list(**params)` sends GET /v1/organizations/users and returns `SyncPage[OrganizationUser]`. In the example, `client` is the SDK client and `params` stands for the update's keyword parameters.

```python
user = client.organization.users.retrieve(user_id)
user = client.organization.users.update(user_id, **params)
page = client.organization.users.list()
```